Choosing the shorter name seemed harmless to the developer of a public library's cataloguing agent. In a logged notification from Claude Managed Agents, two nested fields both pointed to the session that had paused, and she typed the one with fewer characters.

The two do match in a webhook of type `session.status_idled`, sent when the agent awaits input or pauses at its session budget:

```json
"data": {
  "type": "session.status_idled",
  "id": "session_01XYZ...",
  "session_id": "session_01XYZ..."
}
```

Other fields are trimmed from this excerpt. Equal values do not give the fields equal standing: `data.id` is deprecated, and handlers should use the field named for the resource, which for a session is `data.session_id`. In her Python handler, where `data = event.data` comes from the SDK's `client.beta.webhooks.unwrap()`, the fix is one line:

```python
session = client.beta.sessions.retrieve(data.session_id)
```